401 `authentication_error` comes back from the Claude API when the credential header, `x-api-key` or `Authorization`, is missing. It also comes back when the API key has an invalid format or has been revoked or deleted. One exception applies to the missing-credential case: the Python and TypeScript SDKs fail before sending the request, so code that uses them has no 401 to catch.